`.with_streaming_response` in the Anthropic Python SDK delays reading the HTTP response body until you call a reading method. The methods fall into three groups:

* `.read()`, `.text()`, and `.json()` read everything at once.
* `.iter_bytes()`, `.iter_text()`, and `.iter_lines()` read in pieces.
* `.parse()` returns the object that the API method itself returns.

The related property `.with_raw_response` behaves differently. It reads the full body at the time of the request, except when the method streams its result, as happens with `stream=True`.